**What Test a Telemetry Destination leaves unchanged**

Test a Telemetry Destination, the Claude API endpoint that sends a test span to an organization's OpenTelemetry destination, does not alter three things about that destination: its configuration, its `state` and its `delivery_health`. The destination does not have to be enabled, either, since a disabled destination can be tested as well.

```
POST /v1/organizations/telemetry_destinations/{destination_id}/test
```